**`commands/build-env.md` (Validated Input Command example)**

`commands/build-env.md` is the "Validated Input Command" example in the command-development skill of the plugin-dev plugin (anthropics/claude-plugins-official). This Claude Code plugin command takes an environment as its argument and checks it with inline bash, written as `!` followed by a backquoted shell command. The check passes `$1`, the first argument, to `grep` and prints `VALID` for `dev`, `staging` or `prod` and `INVALID` otherwise.

```markdown
---
description: Build for specific environment with validation
argument-hint: [environment]
allowed-tools: Bash(*)
---

Validate environment argument: !`echo "$1" | grep -E "^(dev|staging|prod)$" && echo "VALID" || echo "INVALID"`
```